Aisha, a research assistant, got a Claude Code error saying that a newer version was required. She ran `claude update`, started a new session, and met the same 400 with the code `claude_code_version_too_old`.

Her install follows the stable release channel. On that channel, `claude update` does not move past the newest stable release, and the newest stable release can still be below the required minimum. The fix is to move Claude Code to the latest channel and then update again:

```bash
claude update
```

One case is out of her hands. An organization can pin the channel or the version through managed settings. If her university has done that, Aisha needs to ask her admin to change the pinned value.